**Division of labor: OAuth with raw HTTP and with an SDK**

A login made with the `ant` CLI produces an OAuth access token for the Claude API. How much you must do to use it depends on what sends the request.

With raw HTTP, such as curl or httpx, the headers are your job. The header name follows the credential type: `x-api-key:` carries an API key, and `Authorization: Bearer` carries an OAuth token. A script written for a key needs its header replaced along with its secret.

```sh
-H "Authorization: Bearer $(ant auth print-credentials --access-token)"
```

With an SDK, your job is to place the token in the environment of the process. The `--env` flag prints assignments for `ANTHROPIC_AUTH_TOKEN` and, where the profile defines a base URL, `ANTHROPIC_BASE_URL`. Those assignments are bare `KEY=value` text without `export`, so a child process would not inherit them unless the shell auto-exports them. That is the purpose of `set -a` here:

```sh
set -a; eval "$(ant auth print-credentials --env)"; set +a
python my_script.py
```

The SDK inside `my_script.py` then picks up the token, as long as `ANTHROPIC_API_KEY` is unset, since a key takes priority.

The beta header is the last difference. In Python and TypeScript, the SDK adds `anthropic-beta: oauth-2025-04-20` automatically when it authenticates with an OAuth token or a federation token. A raw client adds nothing for you, so that header is the thing to try if a raw call returns 401.